**Anthropic `stop_reason` and MCP sampling `stopReason` in SEP-1577**

`stop_reason` in the Anthropic API takes six snake_case values in the list given by SEP-1577, the Model Context Protocol (MCP) proposal "Sampling With Tools". The `stopReason` field that the proposal defined on `CreateMessageResult` is spelled in camelCase, names four values and also accepts an open string. SEP-1577 was created on 2025-09-30 and has Final status, so both lists reflect a historical record and the current MCP specification takes priority.

```typescript
// Anthropic API
stop_reason: "end_turn" | "max_tokens" | "stop_sequence" | "tool_use" | "pause_turn" | "refusal"
// MCP sampling
stopReason?: "endTurn" | "stopSequence" | "toolUse" | "maxToken" | string
```